A support engineer's team collects bug reports in a shared channel, and she wants a single instruction that has Claude Code work through them regularly. The Claude Code team offers this example prompt for a proactive loop, meaning a loop triggered by an event or schedule with no human in real time:

```
/schedule every hour: check #project-feedback for bug reports. /goal: don't stop until every report found this run is triaged, actioned, and responded to. When fixing a bug, use a workflow to explore three solutions in parallel worktrees and have a judge adversarially review them.
```

The `/schedule` part sets the hourly trigger. The `/goal` part defines done for each run: every report found is triaged, actioned, and responded to. The last sentence calls for a workflow that tries three solutions in parallel worktrees with an adversarial judge. As of June 30, 2026, `/schedule` and dynamic workflows were in research preview.